**From payroll situation to Gusto blocker message**

A company paying by paper check has to handle that portion inside Gusto itself, because the integration cannot stage it; the matching blocker reads "check payments unsupported." An owner who still needs to link a bank fixes that in Gusto's settings, and the message is "bank account not connected via Plaid." A run containing only salaried staff can nonetheless be stopped at the account level by "hourly employees unsupported." These interpretations come from payroll-prep, part of Anthropic's small-business plugin.